# Revoking an API Key in the Claude API

An API key is the credential that authenticates requests to the Claude API. When an organization is finished with a key, the Revoke API Key endpoint switches it off permanently:

```
POST /v1/organizations/api_keys/{api_key_id}/revoke
```

Revocation is a one-way operation and can't be undone. Once a key has been revoked, its `status` becomes `archived`, and any request that presents the key is refused.

The endpoint identifies its target through a single path parameter, `api_key_id`. This string is the ID of the key, a value such as `apikey_01BcDeFgHjKmNpQrStUvWxYz`, and it goes into the URL between `api_keys/` and `/revoke`.

A successful call answers with HTTP 200 and an `APIKey` object, the record that describes the key. Anthropic's example response contains eleven top-level fields: `id`, `created_at`, `created_by`, `expires_at`, `key_type`, `name`, `partial_key_hint`, `principal`, `scope`, `status` and `type`. The last of these carries the value `"api_key"`.

Three of those fields are nested objects in the example:

| Field | Contents in the example |
|---|---|
| `created_by` | an `id` and a `type` of `"user"` |
| `principal` | a `type` of `"user_actor"` and a `user_id` |
| `scope` | a `type` of `"workspace"` and a `workspace_id` |

The names of the identifiers differ from one object to the next. The `created_by` object uses a plain `id`, whereas `principal` uses `user_id` and `scope` uses `workspace_id`.